A scientist who wants to finetune a Claude model for a research project will not find that access through an API from Anthropic at this time. The available route is AWS Bedrock, where finetuning access to Claude models is in preview mode. Free research credits cannot be counted on for it, because finetuning through AWS Bedrock is not covered by Anthropic's AI for Science Program.